# Self-check: SDK calls for Claude JSON outputs

JSON outputs make Claude's response follow a schema sent as `output_config.format`. Each SDK gets the schema there in its own way.

**1. Which method does the Ruby SDK use for a typed result, and where is the result?**

It uses `client.messages.create` with the class passed as `output_config: { format: ContactInfo }`. The SDK derives a JSON schema from the class and transforms it, and the typed Ruby object is in `message.parsed_output`.

**2. How is that Ruby class written with an email and a true-or-false flag?**

```ruby
class ContactInfo < Anthropic::BaseModel
  required :email, String
  required :demo_requested, Anthropic::Boolean
end
```

**3. In `client.messages().parse::<ContactInfo>(params).await?`, what supplies the format in the Rust SDK?**

The type parameter does. The SDK transforms the schema of `ContactInfo` and sends it as `output_config.format`, with no format set in the request builder.

**4. Which crates does that Rust type depend on?**

`JsonSchema` comes from `schemars` and `Deserialize` from `serde`. One command installs them with the SDK: `cargo add anthropic schemars serde --features anthropic/schemars,serde/derive`.

**5. A TypeScript request uses `client.messages.parse()` together with web search. What is wrong?**

With server tools such as web search, the JSON to read is in the last `text` block, because Claude may have written JSON or text around the tool call in earlier blocks. The parse helpers in TypeScript and Python take the first `text` block. The request should go through `client.messages.create()`, and the code should read the last one.